**Q: One API wants its key in a header and another wants it in the body. Does the road trip planner need separate vaults or credential types for that?**

One vault and one credential type cover both. The road trip planner quickstart's `agents/setup.sh` provisions two Claude Managed Agents vault credentials with opposite values of `injection_location`, the field that controls where a placeholder may be swapped for the real secret at egress. Each value is hardcoded to the location its vendor documents:

| secret | host | injected in |
|---|---|---|
| `NATIONAL_PARK_SERVICE_API_KEY` | `developer.nps.gov` | header (`X-Api-Key`) |
| `WINDY_API_KEY` | `api.windy.com` | body (`"key": ...`) |

The National Park Service key goes in a request header and the Windy key goes inside the JSON body. The model never sees either value.